**Confirming that `promptCacheTtl` took effect**

*I set `promptCacheTtl: 1h` in our gateway policy and restarted. How do I know it's working?*

Test it from a client. Sign in to the Claude apps gateway as a user the policy matches, then check which TTL, or cache lifetime, your prompt cache writes used. You're looking for one hour in place of the default five minutes.

Repeat the check for each model the gateway serves by passing `--model` to Claude Code. The per-model pass matters because an upstream that rejects the one-hour TTL fails the request, with no retry at five minutes by the gateway or Claude Code. The key also needs Claude Code v2.1.242 or later on both the gateway server and clients.